Two fingerprints meet whenever a Claude API request references an earlier response for cache diagnostics. One was stored when the previous request opted in, keyed by its response `id`. The other is rebuilt from the request that has just arrived. The API checks one against the other in search of the first place where they stop agreeing, and that first point of divergence is what gets reported back to you. It arrives attached to the response as an object named `diagnostics`.